Lower-is-better metrics in the claude-api skill's full eval report viewer include latency, cost and error rate. The Summary chart and the colour scale should both present a smaller value of these metrics as the better result. When either one suggests that higher is better, a person opening `report.html` forms a first impression that is the reverse of the truth, so the direction is verified before handover.